An assistant principal observing science classes keeps seeing objectives so broad that she cannot tell what students are meant to do or understand. Anthropic's `k12-lesson-plan-creation` skill forbids merging the dimensions of a science lesson into a single vague objective. Its plans have a section called "Three-dimensional learning targets," which states each dimension explicitly and separately, with the framework names spelled out:

- Science and Engineering Practice: "Students will [practice verb] to [purpose]"
- Disciplinary Core Idea: "Students will understand that [specific content idea]"
- Crosscutting Concept: "Students will apply [named concept] to [specific use]"

This format applies in all grade bands. The targets appear as three separated bullets, one per dimension, so she can read the practice, the content idea and the named concept each on its own line.